A pest control company's advice line shows one generic apology whenever Claude's streamed reply is halted, and the developer would like to say why when a reason exists.

In the Messages API, a stream stopped by a safety classifier reports this on the `message_delta` event. Its `delta` holds `stop_reason` with the value `"refusal"`, along with a `stop_details` object. That object has `type` set to `"refusal"`, plus a `category` and an `explanation`.

Both `category` and `explanation` can be `null`, so the generic apology has to stay as the default. In Python, with `data` as the parsed JSON of the `message_delta` event:

```python
delta = data["delta"]
if delta["stop_reason"] == "refusal":
    details = delta["stop_details"]
    notice = details["explanation"] or "This response was stopped."
```

The notice replaces whatever partial text the customer had already seen.